# A pairing session: wiring a billing key into an agent

Two engineers are adding a billing service to an agent on Claude Managed Agents (beta), running in a cloud environment.

**Ines:** I pasted the billing key into the system prompt for now.

**Tomas:** Take it out. Prompts, messages, and agent definitions are no place for keys. Store it in a vault as an environment variable credential, then pass the vault ID in `vault_ids` when you create the session or deployment. Our Go service spells that `VaultIDs`.

**Ines:** Done. I left `injection_location` out to get the safe default.

**Tomas:** That setting says where in a request Managed Agents may replace the placeholder with the real key. Leave the object out on create and you get header and body both. Does billing read the key from a header?

**Ines:** It does.

**Tomas:** Then update it to this:

```json
{"header": true, "body": false}
```

**Ines:** Could I just send `header`?

**Tomas:** An update touches only the fields you include, so `body` would stay enabled. Name both. We want bodies off because they're often built from things the agent reads, which exposes a key more.

**Ines:** What if billing wanted the key in the body?

**Tomas:** It would get the placeholder and reject the call. That's why you check first.

**Ines:** So the key is locked down now?

**Tomas:** Only partly. Sandbox code can still use it on every host the credential allows, and the agent can do whatever the key can. Ask billing for a key with just the permissions this agent needs.

**Ines:** Same idea for the mounted GitHub repository?

**Tomas:** Yes: a fine-grained token, minimum permissions. Sandbox code can fetch and push with it all session, so skip write access unless the agent must push.